# Annotated log: four failed Messages requests from one afternoon

A team logged four errors from Claude API requests made with Developer API keys, the secrets created in the Claude Console and sent with each request. All four involve `anthropic-workspace-id`, the header that names the workspace a request runs in. The status code narrows the cause each time.

**13:02, 400 `invalid_request_error`.** The message read `anthropic-workspace-id header must be a valid workspace ID.` A config file held the workspace's display name where its ID belonged. A 400 of this type also comes back when a key scoped to the organization sends no header at all, so the message text separates the two cases.

**13:40, 404 `not_found_error`.** The caller used a key scoped to the staging workspace but sent the production workspace's ID. A key scoped to one workspace can skip the header entirely. When the header is present, it has to match the key's own workspace, and any other workspace is out of the key's reach. Removing the header fixed the request.

**14:15, 404 `not_found_error` again.** An engineer searched the config for the identifier in ``Workspace `<uuid>` not found.`` and got no match, because the message prints the workspace's UUID and the config stores the `wrkspc_` ID. The workspace did exist. This key was scoped to the organization, and its owner had no access to that workspace. The same message covers a nonexistent workspace and a key that works only in a different one.

**15:30, 403 `permission_error`.** The message was `The account linked to this API key does not have permission for this endpoint.` The key's owner held the Workspace Billing role in the named workspace. Neither Workspace Billing nor Workspace User can send Messages requests, so the remedy was a role change from an organization admin.